Someone who keeps images on a Windows PC and wants an AI agent to process them on that same machine can find a plugin for this purpose in the Claude marketplace. The work happens locally, on the user's computer and on the user's files. This plugin is called Contenta Converter, after the program that it lets the agent operate, and its listing has an "Add to Claude" button.